**When `/vendor-review` applies**

The `/vendor-review` skill, part of the Operations plugin in Anthropic's anthropics/knowledge-work-plugins repository, lists four situations it is meant for. The first is reviewing a proposal from a new vendor. The second is deciding whether to renew or replace a contract, and the third is comparing two vendors side-by-side. The fourth is building a total cost of ownership (TCO) breakdown and negotiation points before procurement sign-off.